The weekly digest that an insurance broker sends to department heads should show who asked for more Claude usage and how each case ended. While testing, the developer notices that a colleague who resigned last month is missing from the results.

That gap is expected. The Spend Limits API, offered to Claude Enterprise organizations only, lists these asks, called spend limit increase requests, at `GET /v1/organizations/spend_limit_increase_requests`, and it excludes requests whose requester is no longer a member of the organization.

Results arrive most recent first. Two filters narrow them: `status[]` takes `pending`, `approved`, or `denied`, and `actor_ids[]` selects requesters. Each value repeats the bracketed name:

```text
status[]=approved&status[]=denied
```

For one department's digest, add its members through `actor_ids[]`. The request needs an Enterprise Admin API key with the `read:spend_limits` scope.